PR Steward overlaps with auto-fix and the `/steward` command in Claude Code, since all three work on failing checks and review comments. They differ in identity and billing. PR Steward acts as the Claude GitHub App and bills your organization. Auto-fix and `/steward` run in your own sessions, act as you, and count against your own usage. PR Steward is in public beta on Team and Enterprise plans.